**Q: What are all the effort-related ways `between_tools` can give me a 400 on Claude Sonnet 5.5? I'd like to guard against them before we ship.**

There are two to guard against when you send `thinking: {"type": "between_tools"}`, the setting that turns off up-front thinking.

1. The effort level is too high. Claude Sonnet 5.5 accepts `between_tools` at `high` or below, and a request at `xhigh` or `max` returns a 400 error.
2. Effort changes mid-conversation. A per-message `output_config.effort` that differs from the level currently in effect also returns a 400 error.

If your design needs a different effort level from turn to turn, use adaptive thinking for that conversation. Per-message effort changes need it, and that feature is in beta.